**Who signs off on fast-tracking an MCP feature's removal, and where does that get written down?**

The Core Maintainers approve it, under the governance decision process. SEP-2596 (created 2026-04-17), the Model Context Protocol's feature lifecycle and deprecation policy, calls this expedited removal: shortening the twelve-month minimum deprecation window because the feature is an active security risk.

Where the approval is recorded depends on timing. Normally it goes in the deprecation SEP, the proposal that deprecates the feature. If the risk surfaces after that SEP is already Final, a short expedited-removal SEP records the approval and references the original one. In either case the shortened window must still give at least ninety days between the feature becoming Deprecated and its earliest removal.